**`effort` levels and syntax in Managed Agents**

`effort`, set in the `model` object of a Claude Managed Agents agent, names one of five levels: `low`, `medium`, `high`, `xhigh` or `max`. A given model may support only some of them. The level is accepted as a plain string or as an object with a `type` key:

```json
{"id": "claude-opus-5-6", "effort": "high"}
{"id": "claude-opus-5-6", "effort": {"type": "high"}}
```